A language-practice app calls Claude for conversation drills, pronunciation tips and weekly progress emails, all from the same workspace. A developer goes looking for a way to send only the conversation drills' safety data to a school district's chosen storage.

Enterprise Frontier Safeguards (EFS) is scoped to the workspace. Once a workspace has EFS on, it applies to every request in that workspace, so drills, tips and emails are all covered if they share it. The developer's decision is therefore which requests belong in a workspace with EFS on.

Encryption has the same boundary. A customer-managed key encrypts that workspace's data, and the key is optional: EFS can be on with or without one. Offering EFS to customers such as the district is in beta and needs Anthropic's approval.